Bedirhan Keskin, who won the Built with Opus 4.7 hackathon with the medical training tool Medkit, advised other builders to work with Claude as a thought partner, not just a coding agent. His example came from Medkit's voice engine. His first instinct was to self-host it, but Claude suggested using a cloud provider in order to move faster.